`peer_addr` tells you whether the proxy warning `connection from a non-loopback address` needs attention on a Docker Compose install of an MCP tunnel in Claude Enterprise. On Docker Compose, the proxy writes this warning for each request. Compare the logged `peer_addr` with the address of the `tunnel-client` container: a match means the warning is expected. That reading applies only to Docker Compose, since on Helm the same message means that something other than the pod's tunnel client connected.